Visits to a small bookshop's website dropped last month. Its owner, Noor, has two questions: are fewer people finding the shop through unpaid Google results, and do those who arrive behave differently?

The Windsor.ai for Shopping Feeds plugin for Claude has a separate skill for each question, and both analyze data through Windsor.ai. The `google-search-console` skill covers a site's organic Google Search performance, with clicks, impressions, CTR (click-through rate) and average position. The `google-analytics-4` skill covers Google Analytics 4 (GA4) website or app analytics, including sessions, users, new users, engagement and conversions/key events.

Noor's first question matches the Search Console skill, where she can see whether impressions or average position slipped. Her second matches the GA4 skill, where sessions, engagement and conversions describe activity on the site.